**Hooks for per-directory checks in Claude Code**

Hooks are Claude Code's mechanism for automating actions, and in a monorepo or large codebase they can run linters or type-checkers on a per-directory basis after Claude edits files. A repository with `packages/api/` and `packages/web/`, for example, can have each directory checked by its own linter or type-checker. Adding these hooks is a refinement to make once the rest of the large-codebase configuration, such as per-directory CLAUDE.md files and deny rules, is in place.